A research administrator at a biotech company has 200 charge codes in a spreadsheet. She doesn't want scientists inventing variants like "cc1042" when they label their Claude projects.

When an Owner creates a project tag in Claude Enterprise, the Allowed values setting decides this. "Predefined values only" has users choose from the owner's list, while "Any value" lets them enter their own. Her case calls for "Predefined values only."

The list goes under Values, entered one value per line or added as a CSV file with a single column and `value` as the header:

```
value
CC-1042
CC-1043
```

When finance issues new codes, an Owner opens the tag on the Tags page and clicks "Add values" or "Import CSV." Values are visible to all users in the organization, so sensitive information should stay out of them.